**In what order should each iteration update `messages` and `prev_id` when using cache diagnostics in Python?**

Add the user turn, call the Claude API, report any reason, then store the reply and the new ID. Cache diagnostics compares each request with the response named in `previous_message_id`, so `prev_id` starts as `None` and changes only after the call returns.

```python
client = anthropic.Anthropic()
SYSTEM = "You are an AI assistant analyzing a large document. <document>...</document>"
messages = []
prev_id = None

for user_message in ["List the key terms.", "Now the deadlines."]:
    messages.append({"role": "user", "content": user_message})

    response = client.beta.messages.create(
        model="claude-opus-5-6",
        max_tokens=1024,
        cache_control={"type": "ephemeral"},
        system=SYSTEM,
        messages=messages,
        diagnostics={"previous_message_id": prev_id},
    )

    if (
        response.diagnostics is not None
        and response.diagnostics.cache_miss_reason is not None
    ):
        print(response.diagnostics.cache_miss_reason.type)

    messages.append({"role": "assistant", "content": response.content})
    prev_id = response.id
```

Both `None` checks are needed: the first covers the opening turn and unchanged requests, and the second covers a comparison that's still pending.